What should go into a support message about a caching discount that never appeared? The developer of a board-game rules explainer faces that question after `claude-opus-5-6` refused a request and the follow-up on another model didn't get the expected credit. The app's logs record an identifier only for the final call.

The issue concerns fallback credit (beta, header `fallback-credit-2026-07-01`), where a token returned with a refusal keeps the retry from paying to cache the conversation twice. Support needs two request IDs for this feature: the one from the refusal and the one from the retry. The developer changes the logging to store both as a pair and sends them together.

Before writing in, it helps to check `usage.fallback_credit.status` on the retry. A value of `redeemed` means the credit applied, though only to the part that the first model read from its cache.